Anthropic's 3-statement-model skill, in the financial-services GitHub repository, lists core linkages that must always hold in a completed model. Alongside the balance sheet, cash and net income checks, four more differences must equal zero: Closing Cash (Monthly) − Closing Cash (Annual); Prior retained earnings (RE) + net income + stock-based compensation (SBC) − Dividends − balance sheet Ending RE; ΔCommon Stock/APIC (additional paid-in capital) on the balance sheet − Equity Issuance in cash flow from financing; and Equity Raised (Year 0) − Beginning Equity Capital (Year 1). The skill's references/formulas.md file holds the formula details.